**Questions and answers: Ticketmaster for Claude**

*Which tools come with the Ticketmaster plugin?*

There are two. The plugin's page in the Claude marketplace lists `find_tickets` first and `unified_search` second.

*What kinds of events does it cover?*

The marketplace description of the Ticketmaster app mentions three categories of upcoming live entertainment: concerts, sports games and theatrical productions. According to that description, the app makes these events easy to discover.

*Does the listing say anything about getting seats?*

It does. Besides helping users find events they love, the Ticketmaster app is said in its listing to let them "secure your seats in just a few taps". That wording is the listing's claim about the app.

*How does the listing sum up the plugin?*

The tagline shown beneath the Ticketmaster name reads "Search Ticketmaster For Events And View Tickets".

*Where is the plugin found, and how is it added?*

Ticketmaster appears as a plugin in the Claude marketplace on claude.com, at https://claude.com/marketplace/plugins/ticketmaster. Someone who wants to use it with Claude follows the "Add to Claude" link on that page, which is marked as opening in a new tab.